**One assistant message per paused response?**

*Using `claude-opus-5-6` with Resumable Messages in Message Batches. My turn has paused twice. I planned to append two assistant messages, one for each response. Or is the token enough by itself?*

Neither. The token doesn't replace the earlier output, because `claude-opus-5-6`, like the other supported models, needs that output to continue the turn. End the resuming batch request with a single `assistant` message, and fill it with the `content` blocks (`Content` in C# and Go) from every response in the turn. For you, that means the blocks of the first and second responses together, not only the newest ones. One exception applies in this beta: if no block is complete yet, add no `assistant` message at all.